Human review of a deployed agent is reduced as the agent earns trust, and a named owner continues to measure it during and after rollout. Ahead of that stage comes an evidence-based go/no-go decision and the final sign-off for launch. In the playbook that Anthropic's forward deployed engineering team published on December 7, 2026, the decision and sign-off make up Phase 4, Go live, while rollout, reduced review and ownership make up Phase 5, Sustain.